Create skills is a custom role capability in Claude Enterprise that decides who can build skills, and the same role's sharing capabilities decide who can share them. These role controls work beneath a broader switch: whether members can create and use skills is an organization-wide setting. It is one of a handful of settings that sit above groups rather than attaching to a single group.